`expires` and `Config dir` are two items in the output of `ant auth status`, the Anthropic CLI command whose main job is showing which credential source and which profile won. The `expires` entry is a time, and `Config dir` is the value to give `ANTHROPIC_CONFIG_DIR` when a Claude API SDK reads a different folder from `ant`. The command reports status only, so its exit code shouldn't be scripted against as a health check.